**Two files, one server name**

Fatima renamed her astronomy server halfway through preparing its public listing. One project file has the new name and another still has the old one, and she is unsure whether the difference matters.

It does for an npm-packaged Model Context Protocol (MCP) server. The MCP Registry (currently in preview) verifies that a server's underlying package matches its metadata, so the `name` property in `server.json` must match the `mcpName` property in `package.json`. For a weather server, `package.json` carries:

```json
"mcpName": "io.github.my-username/weather"
```

and `server.json` carries:

```json
"name": "io.github.my-username/weather"
```

The npm package name, such as `@my-username/mcp-weather-server`, is a separate value that appears as `identifier` in the `packages` entry. With GitHub-based authentication, the server name must also start with `io.github.my-username/`, using her own username. Fatima aligns both values before publishing the npm package and running `mcp-publisher publish`.